**Q: I found `directory-checklist.md` inside the `build-mcp-app` skill. My understanding is that these are actual pass/fail requirements rather than style suggestions. Is that right?**

Yes. The file says of itself that "Each item is a hard review criterion." It is a reference file of the `build-mcp-app` skill, one of three skills in the `mcp-server-dev` plugin in the GitHub repository anthropics/claude-plugins-official. That skill adds interactive UI widgets, such as forms, pickers and confirm dialogs, that render inline in chat. The checklist is a pre-flight step: you run through it before submitting a remote MCP app to the Claude connector directory. Its full path in the repository is `plugins/mcp-server-dev/skills/build-mcp-app/references/directory-checklist.md`.